`change-many-contacts` is the editing skill in the Contact Manager for GoHighLevel plugin, which MakeBox AI lists in the Claude marketplace. It adds or removes tags and changes fields such as owner, city or source, for one GoHighLevel contact or for many. Old and new values are shown first, and the changes are made after approval.